While a region is verifying a customer-owned Cloud Storage bucket for Claude on Google Cloud's Agent Platform, the Claude API's beta Get Google-Managed Data Controls endpoint shows which checks the most recently reported attempt did not pass. They are listed in `failed_checks`, and an empty list means no check has failed. This verifying state has the `type` value `pending` in the `storage` control's `status` map. A region that has no bucket set at all is reported there as `not_configured`.